A Canva Enterprise plan is required for one particular task in the Canva plugin for Claude: turning spreadsheet data into many designs at once. The designs are produced with brand templates, and the user asks for them in plain language in a conversation with Claude. The skill that carries this Enterprise requirement is bulk-create, one of the six specialized skills that the plugin includes.